**Q: Our Cowork scheduled tasks run in the cloud and their OTel events have no prompt text, even though the device key lists `userPrompts`. Why?**

A run of a cloud scheduled task that starts its own session follows the organization's **Content capture** checkboxes and not the `otlpContentCapture` device key. If your organization has no saved selection, that run carries metadata only, which would explain what you see. To add content, select the checkboxes under **Monitoring** in **Organization settings > Data and privacy** and save; they aren't available to every organization yet.

A run that continues an existing session works differently: it carries whatever that session carries. This applies to Cowork monitoring on Team and Enterprise plans.